**Payload grows by 5,200 tokens, deduction by 400**

Between the second and third calls of Anthropic's sample audit loop, input sent rises from roughly 7,800 tokens to roughly 13,000, since the client resends everything and appends another tool result. The amount deducted moves only from 6,800 to 7,200. Resent history explains the widening gap: it fills the request without being counted again. These deductions come from `task_budget`, the advisory token allowance for an agentic loop, which the Claude API provides in beta with the header `task-budgets-2026-03-13`.